**Q: My new Claude Code subagent never shows up. How do I find out why it isn't loading?**

Start Claude Code with `--debug` and read the debug log:

```bash
claude --debug
```

For files in a project, user, managed, or `--add-dir` `agents` directory, three problems cause a skip that gets logged. The first is an invalid `name`: one that begins with `-`, includes `:`, or runs past 256 characters. The second is a `name` with no `description`. The third is YAML that fails to parse, in which case Claude Code reads none of the fields and logs the parse error.

Plugin subagents are treated more leniently. One whose frontmatter lacks a `name` or doesn't parse can still load, using its filename as the name.